**I thought Claude's file tools could never touch anything outside our allowed folders, but I've seen Claude write a plan file in Plan mode. Is that expected?**

Yes, it is one of the exceptions. With `allowedWorkspaceFolders` set, Claude Desktop confines Claude's file tools in a Code session to the allowed roots, meaning the folders that key lists, with a few carve-outs.

The tools may read plugin files. In a local session they may also read Claude Code's own plan files, and in **Plan** mode they can write those plan files too. Apart from these cases, the app keeps the file tools inside the roots. Shell commands follow separate rules, which need a running sandbox.